Kenji is building a Model Context Protocol (MCP) server that exposes his architecture firm's drawing notes for reading. Two kinds of change happen during the day: an existing note gets edited, or a note is added to or removed from the collection. He wonders how the server says which changes it can report.

The `resources` field of `ServerCapabilities` covers this. `ServerCapabilities` is the MCP 2026-07-28 object describing what a server supports, and `resources` is present if the server offers any resources to read. The baseline declaration is:

```json
{
  "resources": {}
}
```

Two optional booleans sit inside it. `subscribe` says whether the server supports subscribing to updates of individual resources, which matches an edited note. `listChanged` says whether the server supports notifications for changes to the resource list, which matches a note being added or removed.